**I disabled a gateway tool in my MCP toolset, the request returned no error, and the agent called the tool anyway. Is that a bug?**

Check the name first. Claude Managed Agents on Amazon Bedrock (beta) raises no error when a name in an MCP toolset's `configs` (C#, Go: `Configs`) matches no tool, so a successful request doesn't prove that the entry applies.

An unmatched entry has two possible consequences. A tool that you meant to disable can remain enabled, as you saw. And when the toolset's permission policy is `auto` or `always_allow`, a call that you intended to hold for approval can run without it. Use the exact `<target>___<tool>` name from the AgentCore Gateway's tool list, and recheck the names each time the gateway's targets or tools change.